Customer demand for agents that run natively inside Notion was strong enough that people rigged together webhooks and custom servers to bring Claude into their workspaces. Eric Liu, Product Manager at Notion, summarized what his team observed: "We saw that customers were willing to jump through hoops to have a native experience of agents within Notion, and Claude was the one people wanted most." That demand made the case for Notion's agent orchestration on Claude Managed Agents.